The "Procedures and surgery" category in Anthropic's `procedure-coding` skill, part of the anthropics/healthcare GitHub repository, takes in anything with an incision, injection, scope, repair or manipulation. When Claude lists these billable services for an encounter, the skill tells it where to look: "Abstract from the procedure note, not the plan." The category is one of six that Claude works through before assigning CPT and HCPCS Level II codes.